**Q: Every release I recreate the same checklist of tasks with only the version name changed. Does Saga have anything for repeating that?**

It does, through templates. In Saga — Project Tracker for AI Agents, a plugin in the Claude marketplace, a template is a reusable set of tasks, and templates support variable substitution. A recurring release checklist in which only one value changes is the kind of task set that this feature describes. Four tools manage templates in Saga:

- `template_create`
- `template_list`
- `template_apply`
- `template_delete`

As their names indicate, these cover making a template, viewing the existing ones, applying one and removing one.